A freelance developer is building a booking screen for a dental clinic. The page needs a calendar of appointments, a patient form with dates and dropdowns, and a consistent look. He uses DevExtreme components and wonders whether one Claude plugin can help with all of these pieces.

Dx Devextreme, made by DevExpress, provides DevExtreme skills for fourteen areas: App Setup, DataGrid, Scheduler, Form, Chat, Button, SelectBox, DateBox, CheckBox, NumberBox, TextBox, TextArea, DataSource and Theming. For the clinic page, the relevant ones include Scheduler, Form, DateBox, SelectBox and Theming, with App Setup available for getting the project started. He can add the plugin from its page in the Claude marketplace, where it appears in the Engineering and Code categories.